**Zod and Pydantic as schema sources in the Claude Agent SDK**

Zod (a TypeScript library) and Pydantic (a Python library) can define the schema for a structured output in the Claude Agent SDK, replacing JSON Schema written by hand. A structured output is validated JSON that an agent returns at the end of its run. Each library does two jobs here. It generates the JSON Schema that the SDK needs, and it parses the agent's response into a fully typed object that offers autocomplete and type checking throughout the codebase.

```typescript
import { z } from "zod";

const FeaturePlan = z.object({ feature_name: z.string(), summary: z.string() });
const schema = z.toJSONSchema(FeaturePlan, { target: "draft-7" });
```